**Q: For the listing screenshots of my MCP app, I was planning to capture the whole chat, prompt included, so reviewers see the context. That's what the Claude connector directory wants, isn't it?**

It isn't. The directory checklist in the `build-mcp-app` skill, part of the `mcp-server-dev` plugin in anthropics/claude-plugins-official, requires screenshots cropped to the app response only, with no prompt text in frame. The same row fixes the count, format and size: a submission includes 3–5 screenshots, saved as PNG, and each must be at least 1000px wide. Crop out the prompt, then confirm that the cropped image still meets the 1000px width. Screenshots are a hard review criterion for a remote MCP app, like every other item on the checklist.